**Should I always pre-warm the prompt cache?**

*A colleague says every Claude API app should warm its cache ahead of traffic. Best practice?*

Not as a blanket rule. Pre-warming means filling the prompt cache before a real request needs it, so that the real request reads the cached prefix instead of waiting for it to be processed. For latency, it's worth doing only where the first request after a quiet spell is visible to a user. A chat assistant whose first morning visitor watches an empty screen is a candidate. A background job whose first call nobody waits on is not. Pre-warming is billed, so in the background case you would be paying for seconds that no one notices.